**Q: My Cowork session keeps running out of disk space. Is there a plugin on the Claude marketplace that deals with that?**

Yes. The Claude marketplace lists a plugin called Vm Disk Cleanup, at claude.com/marketplace/plugins/vm-disk-cleanup. According to its listing, the plugin prevents disk-full errors and also recovers from them, so it is described as covering both the time before a disk fills up and the situation after the error has happened. The listing names two places where it applies: Cowork session VMs, meaning the virtual machines that Cowork sessions run in, and Claude Code environments. Your case, a Cowork session short on disk space, is the first of those two. The listing page has an "Add to Claude" link.